**Can I learn the exact turn where a conversation loses its `thinking` blocks, without re-running my whole agent?**

Yes. The Measure step of `/claude-api preserved-thinking-migration`, part of the `claude-api` skill in Claude Code, replays sessions captured from your integration with `"drop_block"`. It reports which conversations lose `thinking` blocks, at which turn, and why. Blocks are lost when the `system` prompt, `tools` or earlier messages change. The replays are kept small: each one requests only a few output tokens and sets `tool_choice` to `none`, so none of your tools run. They are still real Messages API requests, billed at the model's normal rates, and the skill gives you the cost and asks for approval first.